**I thought MCP servers had to use OAuth before a Claude Managed Agents vault could hold their auth. Mine only hands out a plain token. Am I stuck?**

No, a plain token works. A vault, where Managed Agents (beta) keeps credentials that Anthropic manages for you, accepts two forms of MCP credential. The first is an OAuth credential, which is refreshed automatically. The second is a static bearer token, and that is the form that matches your server. Store the token as a credential with `POST /v1/vaults/{vault_id}/credentials`, then attach the vault to your session by listing its ID in `vault_ids`. Auto-refresh is a feature of the OAuth form, so if the server issues you a different token later, you can change the stored credential with `POST /v1/vaults/{vault_id}/credentials/{credential_id}`.